`files.list` can come back empty in the first moments after a Claude Managed Agents (beta) session emits the `session.status_idle` event, even when the agent did write output. The files take about 1-3 seconds to be indexed and show up in the list after that brief lag. When the TypeScript call below yields no entries at that point, retry it once or twice.

```typescript
const files = await client.beta.files.list({
  scope_id: session.id,
  betas: ["managed-agents-2026-04-01"],
});
```